A QA engineer is studying how Anthropic's browser automation example picks out one particular button on a page and works out where it sits on screen. She wants to know which file to open. In the browser-use-demo quickstart of the anthropics/claude-quickstarts repository, that logic lives in `browser_use_demo/browser_tool_utils/browser_element_script.js`.

The demo's changelog, "Modifications to Microsoft Playwright Source", records this file as modified on 9/23/25 and names its original source as Microsoft Playwright element interaction patterns. The script implements element finding and interaction logic inspired by Playwright's approach to reliable element targeting and coordinate calculation. The changelog describes it as inspired by that approach and links no single Playwright file for it, whereas the neighboring `browser_dom_script.js` is traced to Playwright's `ariaSnapshot.ts`.